Will Siegelin, Product Manager at Zoom, described the effect of Claude on Zoom's AI features in Anthropic's case study: "The quality of our AI features has improved dramatically thanks to our ability to quickly integrate with the new models from Claude. We're seeing much higher user engagement and satisfaction, particularly with our automated meeting summaries and AI-assisted document creation."